**Preventing Claude Code from editing more than you intended**

When a fix should touch one thing and leave the surrounding code alone, say so in the request. An unstated boundary gives Claude Code nothing to hold to, whereas a scope that you state is respected. Wording such as "only change X" sets that limit explicitly, and asking for a diff is the alternative. The Claude Code champion kit groups both approaches under the technique of keeping edits surgical.